**Q: Our records contradict each other all the time. Did Athena Intelligence say anything about how Claude copes with that, and whether auditors can follow what it did?**

Its CEO addressed both points in Anthropic's case study. Brendon Geils of Athena Intelligence said Claude makes professional-grade decisions about conflicting data sources, incomplete information and when to ask for clarification. He also said it explains its reasoning at every step, which is critical for audit, compliance and legal work. On trust, Geils said, "Anthropic's commitment to responsible AI aligns with our regulated customers' requirements and builds confidence among compliance teams." These are Geils's claims from Athena's experience; the company's autonomous workflows ran mostly on Claude Sonnet 4.5, with Claude Opus 4.6 for harder problems, when the case study was written.